An all-or-nothing result is possible when a Claude Code slash command works in an isolated scratch directory instead of the real target. The command creates that workspace with `TEMP_DIR=$(mktemp -d)` and makes its edits there. Success, checked with `[ $? -eq 0 ]`, is followed by `mv $TEMP_DIR/* ./target/`. Failure is followed by a rollback with `rm -rf $TEMP_DIR`, after which no changes have landed and the user can try again. The command-development skill of Anthropic's plugin-dev plugin presents this as its atomic operations template in `marketplace-considerations.md`.